An inventory clerk is being blamed for typos because item `00451` shows up as `451` in a file she passed along. She typed nothing wrong. The data-consolidate skill in Anthropic's Claude for Manufacturing plugin names this Class 3, leading-zero loss: a system exported to CSV and a spreadsheet stripped the zeros on open. It is an extremely common tooling artifact, not a data entry problem. Detection happens at rung 4 of the skill's normalization ladder (its numbered key-matching steps), which tests whether a zero-padded variant of the short key exists on the other side. The skill does not pad blindly and claims the class only when the padded partner is actually present. Its proposed fix restores the padding to the source-of-truth width and reports the width used.